# Raw video and raw audio from the Zoom Linux SDK, compared

A bot using the Zoom Meeting SDK for Linux can save two kinds of raw media: YUV video frames and PCM audio samples. Neither kind of file contains a header, which means the format has to be specified explicitly every time ffplay plays one or ffmpeg converts one. The Linux guide in the Zoom plugin for Claude gives a set of flags for each.

| | Raw video (`video.yuv`) | Raw audio (`audio.pcm`) |
|---|---|---|
| Input type | `-f rawvideo`: raw input, no container | `-f s16le`: signed 16-bit little-endian PCM |
| Layout | `-pixel_format yuv420p`: I420/YUV420 planar | `-ac 1`: mono (`-ac 2` for stereo) |
| Size or rate | `-video_size WxH`: frame dimensions | `-ar 32000`: sample rate |
| Converted to | MP4 | WAV |

The two sides differ in where the numbers come from. For video, the guide says to check the output filename for the frame dimensions, and its commands use 640x360. For audio, the guide says Zoom uses 32kHz, which is why `-ar` is set to 32000.

Playing and converting video:

```bash
ffplay -video_size 640x360 -pixel_format yuv420p -f rawvideo video.yuv
ffmpeg -video_size 640x360 -pixel_format yuv420p -f rawvideo -i video.yuv -c:v libx264 output.mp4
```

Playing and converting audio:

```bash
ffplay -f s16le -ar 32000 -ac 1 audio.pcm
ffmpeg -f s16le -ar 32000 -ac 1 -i audio.pcm output.wav
```

In each pair the format flags are identical between playback and conversion. The ffmpeg version adds `-i` before the input file and names an output file, and the video conversion also names the encoder with `-c:v libx264`.